While sketching an architecture on a whiteboard, Priya draws a locked box for the agent's working files and places her Claude Agent SDK application beside it, reaching in. A colleague asks whether the application belongs outside the box or in it.

It belongs inside. With each isolation technology for secure deployments (the sandbox runtime, Docker containers, gVisor and virtual machines such as Firecracker or QEMU), Claude Code or the Agent SDK application runs within the isolation boundary, which is the sandbox, container or VM itself. The security controls then restrict what the agent can access from within that boundary. Priya redraws the diagram with her application in the box. Resources she wants to keep away from the agent, such as credentials, go outside it.